"Where do I upload the pipeline definition?" An engineer at an audiobook publisher wants many agents to proof chapter scripts, then a later stage to merge the notes, and she assumes she must author that plan herself.

With dynamic workflows in Claude Managed Agents (beta), the agent is the author. Two terms matter. A **workflow** is a program, written by the agent, that runs many agents in phases and combines what they return. A **workflow run** is that program being carried out by the server, in the background.

Her part is configuration. She enables the feature in the agent's top-level `multiagent` field, adds a `system` prompt line saying when to start a run, and gives the session a budget, because each agent in a run uses tokens.

```json
{"type": "multiagent_20261001", "workflows": {"type": "enabled"}}
```

This type is not accepted on Amazon Bedrock.